# Troubleshooting: An MCP Client Won't Start the Authorization Flow

**Symptom:** A Model Context Protocol (MCP) server on an HTTP transport is protected with OAuth, and the client refuses to begin the login.

**Check the server's own metadata first.** These requests need no token. They assume a server at `http://localhost:3000/mcp`:

```bash
curl -i -X POST http://localhost:3000/mcp
curl http://localhost:3000/.well-known/oauth-protected-resource/mcp
```

The first command should print a `401` with a `WWW-Authenticate` header. The second should print the Protected Resource Metadata (PRM) document, which contains the server's URL and the issuer. The standard to consult for this document is RFC 9728, one of the specifications on which MCP authorization is built.

**Check the authorization server's metadata next.** The authorization server is the party that authenticates users and issues tokens, and the client fetches its metadata to learn its endpoints and capabilities. MCP authorization relies on RFC 8414, Authorization Server Metadata, for this subject, and OpenID Connect Discovery 1.0 is the alternative to RFC 8414. Confirm two things in the metadata:

* It contains `code_challenge_methods_supported`. Some clients work without this field, and others refuse to connect.
* Its `issuer` matches the PRM document.

**Know where the issuer appears again.** The client records the issuer before it opens the authorization URL in the browser. After the user logs in and consents, the redirect carries a code and an `iss` value, and the client validates `iss` before it exchanges the code for a token. MCP's underlying specification for Authorization Server Issuer Identification is RFC 9207.